**Claude Managed Agents workflow thread: how do I know it finished, and which event has its return value?**

Completion is signaled by an event, but the return value isn't recorded in one. In Claude Managed Agents (beta), a workflow run is the server running a program that the primary thread's agent wrote, and the run creates session threads. A run thread is done when its `session.thread_status_terminated` event arrives on the primary thread's stream, `/v1/sessions/{session_id}/events/stream`.

No event captures the result that the thread handed back to the workflow, so don't build a handler that waits for one. If you want to examine how the agent worked, you can stream or list that thread's own events to see its reasoning and tool calls. The returned result has no event there either.